The Linux Foundation CRA steward, reached at steward@linuxfoundation.org, is contacted when the Model Context Protocol (MCP) project escalates an actively exploited vulnerability or severe incident under the EU Cyber Resilience Act (CRA). Contact is made by the Core Maintainer or Lead Maintainer who was notified of the problem, and that person works with the steward from then on. Other maintainers do not contact the steward directly, and reporters must use a private advisory.